Wildcards such as `aws-external-anthropic:Create*` and `aws-external-anthropic:Delete*` do not match the IAM actions that add and remove external keys on Claude Platform on AWS. Adding a key with `POST /v1/organizations/external_keys` is named `RegisterKey`, and `DELETE /v1/organizations/external_keys/{id}` is named `DisableKey`. Listing, reading and updating follow the usual verbs: `ListKeys` for `GET` on the collection, `GetKey` for `GET /{id}`, and `UpdateKey` for `POST /{id}`. CloudTrail logs every external key action as a Management event.